**First time configuring a gateway: what goes on each side of a `model_map` line, and do I list every model?**

The left side is a model ID that an agent can name, which is a Claude API ID. The right side is the ID that your gateway expects for it, always in quotes. On a self-hosted Claude Managed Agents server, the setting is `inference.gateway.model_map`:

```yaml
inference:
  gateway:
    model_map:
      claude-opus-5-6: "us.anthropic.claude-opus-5-6"
      claude-sonnet-5: "us.anthropic.claude-sonnet-5"
```

And yes, list each model that your agents use. The server refuses any model that has no entry. With the map above, agents can name `claude-opus-5-6` or `claude-sonnet-5`, and an agent that names another model is refused until you add a line for it.